Priya maintains an internal dashboard for her company's IT team. A week ago a colleague asked someone to join their Anthropic organization, and Priya saved the identifier of that invitation in her database. Now she wants the dashboard to show details for that one invitation only.

The Claude API's Get Invite endpoint fits this job. It retrieves a single organization invite by its ID, which is the value Priya already has. An invite is the record of someone being asked to join an organization. She sends a GET request to `/v1/organizations/invites/{invite_id}` with her saved ID in place of `{invite_id}`. The response is an `OrganizationInvite` object describing that one invite, which her dashboard can then display.